Status 400 comes back every time an engineer on a warehouse-robot simulator tries to start a session. The agent is set up to talk to GitHub at `https://api.githubcopilot.com/mcp/`, and the sandbox runs with restricted network access.

This is an expected check in Claude Managed Agents (beta, header `managed-agents-2026-04-01`). When the environment is `limited`, session creation fails with a 400 error if the agent declares an MCP server whose host is absent from `allowed_hosts`. That field is `allowedHosts` in Java and PHP, and `AllowedHosts` in C# and Go.

One fix is to add the server's host to the list. The other is to turn the check off by setting `allow_mcp_servers` to `true` in the environment's networking. The spelling varies by SDK: `allowMcpServers` in Java, `allowMCPServers` in PHP, `AllowMcpServers` in C#, and `AllowMCPServers` in Go.